A travel-booking company runs an agent on Amazon Bedrock that clicks through hotel extranet screens, plus an overnight bulk job that writes very long destination guides. The engineer's upgrade plan assumes that everything carries over to the newest Opus or Sonnet, including a speed-up option for the live agent.

Three things are absent on Claude Opus 5.6 and Claude Sonnet 5.6, and each affects this plan. First, the `computer_20251124` computer use tool, an earlier version of the tool for operating a screen, isn't available on these models, and Amazon Bedrock is no exception. Any request that declares it has to change before the move.

Second, these models have no 300K batch output, so the guide job should be sized around their 128K max output. Third, fast mode isn't offered on either model unless Anthropic's documentation lists it, so the engineer should check there before counting on it.